An auction house bulk-writes lot descriptions with Claude before each sale. Its script sorts jobs into two piles, those meant to run in the US and those that can run anywhere, then submits and tracks two separate bulk jobs.

The sorting step can go. The Claude Batch API supports `inference_geo`, the parameter that sets where inference runs, and it is set per request. Each request in a batch can specify its own value, so one batch can hold some requests with `inference_geo: "us"` and others with `inference_geo: "global"`.

The usual conditions hold. The parameter is supported on Claude 4.6 and later models, and earlier models return a 400 error when it is included. Each value must be in the workspace's `allowed_inference_geos` list. On those supported models, `"us"` is priced at 1.1x the standard rate and `"global"` at standard pricing.